SEP-2596, the Model Context Protocol (MCP) policy on feature deprecation created 2026-04-17, exempts only one action from the SEP process: executing a removal after the minimum deprecation window has elapsed. Every other change to a deprecation or removal requires a SEP. Examples are extending the timeline, shortening it through expedited removal, and restoring the Deprecated feature to the Active state.